ZDR stands for zero data retention, and the Claude Messages API is marked as eligible for it. The eligibility refers to standard API calls that generate Claude responses. It comes with one qualification: restrictions apply to Covered Models, so the eligible status of the Messages API is not unconditional across all models.